Choosing how to compact an agent's context depends first on the model. For Opus 4.6, the November 24, 2025 Claude Cookbook recommends server-side compaction, which manages context automatically. Developers on an older model, or those who want a cheaper model to summarize, can have the Anthropic Python SDK (0.74.1+) do it. To make `tool_runner` summarize and clear history after usage passes 5,000 tokens, they pass:

```python
compaction_control={"enabled": True, "context_token_threshold": 5000}
```

Here `enabled` switches the feature on, and the trigger point in tokens is the `context_token_threshold` key. That low figure was picked to demonstrate the feature on support tickets.